Plugins API scopes are the permissions attached to an API key that calls the Plugins API, which is available to Claude Enterprise organizations only. There are four of them. `read:plugins` grants every `GET` endpoint and marketplace validation. `write:plugins` grants every `POST` and `DELETE` endpoint, marketplace validation among them, but no reads. `read:org_audit` and `read:compliance_org_data` are read-only, and the second works only while the Compliance API is on. Scopes are not mutually exclusive, so one key can carry several.